Having read through the history of a licensing deal, an in-house attorney asks what she should do with it now. The amendment-history skill, in the commercial-legal plugin of Anthropic's claude-for-legal repository, tells Claude to end its output with a next-steps decision tree, a set of options defined in the `## Outputs` section of the plugin's CLAUDE.md. The tree has five default branches: draft the X, escalate, get more facts, watch and wait, and something else. The skill calls these "a starting point, not a lock-in", and tells Claude to customize the options to what it just produced, whether a summary of changes or a trace of one provision. The choice stays with the attorney. In the skill's words, "The tree is the output; the lawyer picks."